**Scheduling a daily Claude Tag rollup**

A daily Claude Tag rollup is a recurring summary posted in a Slack channel. To schedule one, post this message in a channel Claude is in:

```text
@Claude every weekday at 9am, post a summary of open threads in this channel and anything that looks like it's waiting on someone.
```

The opening words give the schedule, weekdays at 9am. The rest defines the content: the channel's open threads plus items that appear to be waiting on a person.